Session security settings for Claude, which include the Shortened session length control that caps how long users stay signed in, are available to specific roles. On Enterprise plans, those roles are Owner, Primary Owner, and any member with a custom role that has the Identity & Access permission set to "Can manage." Console Admins also have access to the feature for their Console accounts.